**Skills vs. Projects in Claude: aren't they basically the same thing?**

They differ in what they hold and when Claude loads them. A skill is a task-specific procedure, and Claude pulls it in only when your request matches the skill's description. A Project holds background knowledge, and that knowledge is always loaded in the chats inside that project.

To choose, ask what you're storing. Steps for doing a particular job, such as applying brand guidelines, suit a skill. Context that every chat in one project should have from the start suits a Project.